Lena's code loops over one part of the reply after updating Claude's settings for a Slack workspace. It treats every entry as a single object and crashes on just one of them.

The part is `sources`, returned by the Claude API's beta Update Slack Workspace endpoint for Claude Tag (`POST /v1/organizations/claude_tag/slack_workspaces/{id}`). In the example response, `sources` has one entry per setting: `enabled`, `environment_id`, `guest_policy`, `instructions`, `model` and `reply_mode`. Five are single objects, but `instructions` is an array of such objects, as this excerpt shows:

```json
"sources": {
  "instructions": [
    {"slack_channel_id": "slack_channel_id", "type": "slack_channel"}
  ],
  "model": {"slack_channel_id": "slack_channel_id", "type": "slack_channel"}
}
```

Her fix is to iterate over `instructions` as a list and read the other five entries directly. Each object in the example carries `slack_channel_id` and a `type` of `"slack_channel"`.